**The value that every developer on the team will ask for**

A team lead at a travel-booking company has finished setting up Claude through Google Cloud. Five engineers are about to build an itinerary assistant, and each holds `roles/claude.user` on the project. He is writing the kickoff message and wonders what else they need from him.

They need the workspace ID. Everyone who calls Claude Models on Google Cloud (Anthropic managed), the Claude API that Anthropic runs, has to have it. The ID is found in the Claude Console, so he should copy it while he is there and pass it on to his developers.

This handoff matters because of how the roles work. Of the three predefined IAM roles, only `roles/claude.admin` opens the Claude Console. Engineers who hold only `roles/claude.user` can send messages, but that role doesn't let them open the Console to look up the ID.